`git` must not run in the directory where you unpack `/workspace` files copied from a self-hosted Claude Managed Agents session. The rule covers indirect runs as well, such as those through an editor or a shell prompt. An agent wrote these files, so they count as untrusted, and you should unpack them in an empty directory. Before that, confirm that the archive lists the files you expect:

```bash
tar -tf "workspace-$session.tar"
```